**Is waiting switched on with a top-level request parameter?**

*I searched for an option next to `model` and `max_tokens` that enables waiting for async tools and found nothing.*

Waiting comes from a tool declaration. On the Claude Messages API, the wait tool is an entry in the same `tools` array that holds your custom tools, such as `run_tests`. The entry has two fields:

```json
{ "type": "wait_20261101", "name": "wait" }
```

Your application answers each `wait` call, so the waiting itself happens on your side. Write that loop yourself, since the SDK's tool runner doesn't support async tools and answers with an error such as `Error: Tool 'wait' not found`. Async tools need no beta header of their own. Claude Opus 4.8 and newer models accept the wait tool, and older models return a 400 error.